**Which IAM identity needs permissions when short-term API keys are used on Claude Platform on AWS, and what do I grant?**

Grant them to the IAM principal whose AWS credentials generate the token. A short-term API key is a time-limited bearer token, so that principal needs the full API key authentication permission set. The set starts with everything required of a principal that signs requests with AWS Signature Version 4 (SigV4), including:

- `aws-external-anthropic:CreateInference` on your workspace
- `sts:GetWebIdentityToken`
- `sts:TagGetWebIdentityToken`

On top of those, add `aws-external-anthropic:CallWithBearerToken`, the action that allows a principal to use API key authentication. A role set up only for SigV4 calls still needs this last action granted before it meets the requirements for short-term keys.